**What the SEP-2640 limits require of hosts and servers**

The per-skill limits of SEP-2640 (MCP Skills Extension proposal, created 2026-04-23, status Final) are 512 resources and 16 MiB of total file size, and they place different duties on each side. Hosts MUST support skills up to and including those values and MAY support larger ones. Servers SHOULD NOT serve a skill that goes over either limit, because no conforming host is guaranteed to be able to load it.